**Q: My coworkers keep saying chatbots "hallucinate." I only half understand the word, and I'd like to catch it when it happens to me. Where do I learn about it?**

Claude Academy covers this in "Why do AI models hallucinate?", found in the "Capabilities and limitations" part of its "How AI works" collection. It explains three things: what AI researchers mean when they talk about hallucination in AI models, why hallucination may occur, and which tactics you can use to spot it in your own conversations. That matches both of your goals, since you get the researchers' meaning of the term along with practical ways to notice it while you chat.